**Restricting which skills the main agent can use (Python Agent SDK)**

To give the main agent only certain skills, list their exact names in the `skills` option of `ClaudeAgentOptions`; to enable everything that is discovered, pass `"all"` there instead. Patterns don't work as a shortcut. Python Agent SDK 0.2.129 and later check the names up front and reject wildcard-form or malformed ones with a `ValueError`, before any Claude Code process is launched. An app that supplies its own `tools` list should add `"Skill"` to it.

```python
options = ClaudeAgentOptions(skills="all", tools=["Skill", "Bash"])
```